An expired Zoom refresh token calls for re-authorization, so a SaaS app sends the user back to its authorization route. "Building a SaaS App with Zoom OAuth Integration", a guide from the partner-built Zoom plugin in Anthropic's knowledge-work-plugins repository, treats this as an edge case. It wraps the refresh call in a try/catch block and redirects to its example route, `/connect-zoom`:

```javascript
if (error.code === 4735) {
  // Refresh token expired - prompt re-authorization
  res.redirect('/connect-zoom');
}
```

By the guide's account, the signal for this condition is error code 4735.